The Unstructured Foundation plugin, which appears in the Claude marketplace on claude.com, provides MCP (Model Context Protocol) access to four capabilities. According to its listing, these are source setup, processing status, document search, and document retrieval. The first two concern connecting sources and checking on processing, while the last two concern finding and fetching documents.